An initial event is what sets the agent to work in every session created by a scheduled deployment, the beta Claude Managed Agents feature that starts sessions on a cron schedule. At least one is required. A text prompt takes the form of a `user.message` event placed in `initial_events`:

```json
{"type": "user.message", "content": [{"type": "text", "text": "Run the weekly compliance scan."}]}
```

The other accepted type is `user.define_outcome`, which can take the place of the message.